Nine threads can be quiet while a tenth works, and the whole Claude Managed Agents (beta) session still counts as `running`. The same value can persist with none of a workflow run's threads working, as long as that run is running. When no thread has work in progress and one is waiting on your client, the value is `idle`. This aggregate is the session's `status` field (`Status` for C# and Go).